**Q: Checking dependencies before I deploy the Modal self-hosted sandbox quickstart. Both images are held to the 2.x Anthropic Python SDK, right?**

Yes. The Modal demo in Anthropic's claude-quickstarts repository (`managed-agents/self-hosted-sandboxes/modal`) pins the same range in both of its images:

```
anthropic>=2.0.0,<3
```

That range allows version 2.0.0 and later releases of the `anthropic` package and excludes version 3 and above. The demo's two Python files both rely on the SDK: `modal_sandbox_webhook.py` uses it to verify webhooks and drain the self-hosted environment's work queue, and `sandbox_runner.py` uses its worker inside the Modal Sandbox to handle a claimed work item. Editing either Python file requires a redeploy with `modal deploy modal_sandbox_webhook.py`.